**Complete list of EFS differences on Amazon Bedrock**

*Short version, please: which parts of the EFS docs should a Bedrock platform read differently?*

The Enterprise Frontier Safeguards (EFS) pages linked from the Bedrock platform guide describe Claude Platform. A company serving Claude to its end customers through Amazon Bedrock makes five substitutions:

1. A workspace with EFS on becomes the end customer's Bedrock project.
2. A workspace without EFS becomes requests sent without a project. Amazon stores and reviews those if they are retained.
3. Storage is set up through AWS.
4. Safety Cases, which report possible misuse found by automated review, come only as files.
5. Alerts for new Safety Cases come from S3 event notifications.